**Q: I keep getting lost working out which object leads to which feature in Zoom's Windows video SDK. Is there a map somewhere? A quick checklist for when things break would help too.**

The `video-sdk/windows` skill in the partner-built Zoom plugin for Claude includes both. Its Singleton Hierarchy document, `concepts/singleton-hierarchy.md`, is a 5-level deep navigation map showing how to reach every feature of the Zoom Video SDK for Windows. The skill ranks it among its most critical documents and sends the question "How do I navigate to [controller]?" there. For operations, the skill provides `RUNBOOK.md`, a 5-minute preflight and debugging checklist.